Five different situations look the same at the tier level of a Claude API user profile: a Cyber Verification Program tier still in review, one that was declined, one that was withdrawn, one never applied for, and one approved but not applied to this profile. All read `inactive`, and the response does not tell them apart. Only a tier that applies to the profile reads `active`. The value is the `status` of an entry in `programs.cyber.tiers`, available when the request sends no user-profiles beta header.